Anything's architecture gives its app-building agent full visibility into the user's stack. The agent sees runtime behavior, meaning how the software acts while it runs, and not just the codebase. Anthropic's case study on the startup notes that this design requires a model with strong tool calling, reliable reasoning across many steps and consistent coding quality, so Anything's evaluation of models went beyond raw generation quality.